**Pause before linking organizations or accepting more ZDR terms**

A link between two organizations is something you cannot reverse on your own, so when the Verification Portal offers one, check with your Anthropic account team before going further. The same advice applies to a Claude Platform company that has already accepted zero data retention (ZDR) terms, or whose offerings are all non-promptable. Such a company may turn out to have no need for the Platform Zero Data Retention terms.